**What is the vidIQ plugin in the Claude marketplace actually for?**

The vidIQ plugin is listed in the Claude plugin marketplace as a tool for video creators. According to its listing, it uses live vidIQ creator intelligence for three purposes: researching YouTube and short-form video, analyzing performance, and making stronger content decisions. The word "live" describes the vidIQ intelligence that the plugin draws on. Its scope covers short-form video as well as YouTube, although several of its individual components, such as vidiq-channel-audit and vidiq-comment-insights, are described in terms of YouTube channels and YouTube comments. The marketplace page offers an "Add to Claude" link.